**How much attention does rollback deserve when an agent is involved in deployments?**

More than any other path, according to Anthropic's AI-native SDLC playbook (August 2026), which says rollback should be the most rehearsed path in the pipeline. It should be a single command that the agent can run, and it should be exercised regularly in staging. The reason lies in the next stage of the playbook. In Stage 6: Maintenance, the "closing the loop" play has a deterministic script watch production and invoke Claude when a control band, the expected range around a metric's baseline, is breached. That play calls the rollback on a breach, so the rollback has to be proven in advance.